**Why raw Zoom video on Windows takes `width * height * 1.5` bytes**

A raw video buffer from the Zoom Meeting SDK on Windows totals `width * height * 1.5` bytes. The Y plane accounts for `width * height` bytes of that. The U plane and the V plane each hold `(width/2) * (height/2)` bytes, a quarter of the Y plane apiece, which supplies the remaining half. This layout of three separate planes is the YUV420 (I420) planar format, which the Zoom plugin's Windows reference in Anthropic's knowledge-work-plugins repository names as the SDK's video format.